**The memory tool on Claude Platform: API, models and platforms**

The memory tool lets Claude store and retrieve information across conversations by working with files in a directory under `/memories`. Claude can create, read, update and delete those files, and they persist between sessions. A developer reaches the feature through one API: the Messages API, where its status is Available. In endpoint terms, that means a request to `/v1/messages` that includes the `memory` tool.

Model choice does not limit the feature. Every model supports the memory tool through the Messages API, so a team can pick a model such as `claude-opus-5-6`, `claude-sonnet-5-6` or `claude-haiku-5-5` for reasons of its own and still have memory available.

Platform coverage spans seven places where Claude is served:

1. Claude API
2. Amazon Bedrock
3. Amazon Bedrock (bedrock-runtime)
4. Claude Platform on AWS
5. Claude Models on Google Cloud (Anthropic managed)
6. Claude Models on Google Cloud (Google managed)
7. Microsoft Foundry

All seven share the same support entry: Messages API, Available, all models. The feature's status is stable on each of them.

Storage is the part that none of these platforms supplies. The memory tool is client-side, which means that Claude only requests a file operation and the developer's application runs it against storage that the developer controls, returning the outcome in a `tool_result` block. Retention of the memory files is therefore the developer's decision, on the Claude API as much as on Microsoft Foundry or any of the AWS and Google Cloud routes.